Three departments at a furniture company track their work in different ways, and the program coordinator customizing a Claude plugin isn't sure which task tracker the product team uses. Anthropic's knowledge-work-plugins repository covers this case in search-strategies.md, a reference file of the cowork-plugin-customizer skill that lists query patterns for gathering organizational context. Its project management entry suggests these searches:

```
"Asana" OR "Jira" OR "Linear" OR "Monday"
"sprint" AND "tickets"
```

The operators differ between the two lines. The four product names are joined by OR, so any one of them is a match. The words "sprint" and "tickets" are joined by AND, so both must appear. The reference then says to look for task links and project board mentions. For the coordinator, a link to one of the product team's tasks or a mention of its board would point to the tracker in use.